**`blocked` across Claude Code, the desktop app and chat**

An organization's `blocked` setting on a claude.ai connector tool, which keeps the tool away from Claude in Claude Code, is applied equally by the Claude desktop app and by claude.ai chat. Claude can't use the tool in those places either, and there is no way to withhold it from the desktop app's sessions while leaving it available in chat. When every tool on a connector is blocked, the desktop app skips that connector.